Wanting to be thorough, a new IT administrator named Lucía linked Claude to the company's HR gateway and also put the gateway's address on the channel's list of permitted sites, believing Claude needed both. Now the gateway logs show requests from Claude with no token.

The second step caused the problem. In Claude Tag, that list item is an allowed domain entry, which attaches no credential, and it takes precedence over a federated connection when it applies at a narrower scope, or at the same scope and was added first. The federated connection, created through federated agent access, allows the requests it covers without any domain entry.

Lucía removes the entry. Alternatively, she could change it so that it no longer covers the connection's hosts. If tokens are still missing afterward, she checks the connection's **Allowed hosts**, **Methods**, and **Path prefixes**.